An architect at a telecom company ran a sample notebook in which Claude answered a weather question and an interest calculation. Her manager asks whether that proves the approach is ready for their catalog of 1,200 network operations.

The notebook is the Claude Cookbook recipe "Tool search with embeddings" (November 24, 2025). It shows client-side tool search, where Claude calls one `tool_search` tool and the application returns relevant tools matched by embeddings. It uses the Anthropic Python SDK, `claude-sonnet-5-5` and the beta header `advanced-tool-use-2025-11-20`.

The recipe demonstrates the pattern with a small set of tools for clarity, and its tools return mock responses. It says the same approach scales to libraries with hundreds or thousands of tools, and it suggests testing with libraries of that size to see how the pattern performs at production scale. Her next step is to load the real catalog and run representative requests against it.